What happens to an agent's original memories if a reorganization turns out badly? With Claude Managed Agents, nothing happens to them: the store supplied as input is never modified, and the reorganized version lands in a separate output store. The developer reviews that output and discards it when it is not good enough. This review-then-decide arrangement is built into dreams, the memory-curation jobs that the Claude API provides in research preview.